**Can someone paste a working curl for marking an org plugin as required in Claude Enterprise?**

Use the Claude Plugins API's Set Plugin Installation Setting endpoint:

```bash
curl https://api.anthropic.com/v1/organizations/plugins/$PLUGIN_ID/installation_settings/$TARGET \
    -H 'Content-Type: application/json' \
    -H 'anthropic-version: 2026-10-21' \
    -H "Authorization: Bearer $ANTHROPIC_API_KEY" \
    -d '{
          "installation_preference": "required"
        }'
```

Set `$PLUGIN_ID` to the organization-owned Plugin's ID (prefixed `plugin_`). Set `$TARGET` to `organization` for the whole organization, or to an RBAC Group ID (prefixed `rbac_group_`) for one group. `$ANTHROPIC_API_KEY` must be an Admin API key with the `write:plugins` scope. Using `organization` also stops the Plugin from inheriting its marketplace's default.